**How to start a gap analysis with `/privacy-legal:reg-gap-analysis`**

This guide covers the opening moves of the reg-gap-analysis skill in the privacy-legal plugin of Anthropic's claude-for-legal repository.

**1. Give it a regulation.** Pass the name as an argument:

```
/privacy-legal:reg-gap-analysis "Colorado Privacy Act"
```

Or paste the guidance or regulatory text after the command:

```
/privacy-legal:reg-gap-analysis
[paste guidance / reg text]
```

The skill's description also names ordinary requests as triggers, including "does [regulation] affect us", "gap analysis for [state privacy law]" and "compliance check against [reg]".

**2. Know what gets loaded.** The skill directs Claude to your configuration at `~/.claude/plugins/config/claude-for-legal/privacy-legal/CLAUDE.md`. From that file it takes `## Privacy policy commitments` (what you have publicly promised), `## Regulatory footprint` (what already applies to you) and the systems list in `## DSAR process` (what you do operationally; a DSAR is a data subject access request). The later diff also uses the practices recorded in your privacy impact assessments (PIAs).

**3. Expect scoping before any comparison.** Applicability is tested on three grounds: jurisdiction, meaning whether you have data subjects there; thresholds of revenue, user count or data volume; and sector carve-outs. Timing is settled too. That covers the effective date, the enforcement date, which is often later, and any phase-in.

**4. Be ready for a very short answer.** If the regulation belongs to the wrong jurisdiction, your company falls below the threshold, or the rule targets a different sector, the skill shrinks the whole analysis to a single line:

> "Doesn't apply. Here's why: [reason]. No action needed."

When the regulation does apply, the workflow continues to extracting requirements and comparing them with what was loaded in step 2.